# Worked example: registering a customer's key through Google Cloud (Anthropic managed)

**Situation.** A team calls the Claude API through Google Cloud (Anthropic managed). One of its customers has an AWS KMS key, and that customer is represented by the user profile `uprof_01SDCCSbTxrXDpWc1phhtcfK`. The team wants an external key config, the organization-scoped record of a KMS key that workspaces attach to, created with the beta Create External Key endpoint.

**Building the URL.** Start with the host `claude.googleapis.com`, add `/v1/projects/$ANTHROPIC_GOOGLE_CLOUD_PROJECT/locations/global/claudeOrganization/invoke`, and finish with the ordinary Claude API path `/v1/organizations/external_keys`. The segment `v1` appears twice in the result, once for each half.

**Choosing the credential.** The bearer value on this route is a Google access token rather than an Anthropic API key. The command `gcloud auth application-default print-access-token` prints it, and shell substitution places it in the `Authorization` header.

**Sending the request.**

```bash
curl https://claude.googleapis.com/v1/projects/$ANTHROPIC_GOOGLE_CLOUD_PROJECT/locations/global/claudeOrganization/invoke/v1/organizations/external_keys \
    -H 'Content-Type: application/json' \
    -H 'anthropic-version: 2026-10-21' \
    -H "Authorization: Bearer $(gcloud auth application-default print-access-token)" \
    -d '{
          "provider_config": {
            "kms_arn": "arn:aws:kms:us-east-1:111122223333:key/abcd1234-5678-90ab-cdef-000011112222",
            "type": "aws"
          },
          "user_profile_id": "uprof_01SDCCSbTxrXDpWc1phhtcfK"
        }'
```

**Reading the body.** The `provider_config` object describes where the key lives, so it says `"type": "aws"` and gives the ARN in `kms_arn`, even though the request travels through Google Cloud. The `user_profile_id` ties the key to this customer. That tie cannot be altered afterwards, and the key can be attached only to a Workspace whose user profile matches.